**Keeping participant videos correct in a Zoom Video SDK web app**

Rendering participant videos properly depends on hearing about four kinds of change, because the Zoom Video SDK for Web is event-driven. The app has to know when another person's video starts or stops, when someone joins, when someone leaves, and when a participant's state (mute, video) updates. The partner-built Zoom plugin in anthropics/knowledge-work-plugins states that listening for these is mandatory. In the same order, the event names passed to `client.on(...)` are `peer-video-state-change`, `user-added`, `user-removed` and `user-updated`.